**If my Docker container restarts, does my hosted Claude Agent SDK agent forget the conversation?**

Not if its session files live on a mounted volume. In the Claude Cookbook notebook "Hosting your agent" (published May 22, 2026), the Python research agent ran in Docker with a volume mount that preserved `/data`. After two turns, the container was restarted and a follow-up went to the same URL:

```bash
cd hosting/docker && docker compose restart && sleep 3
curl -N -s -X POST http://localhost:8000/sessions/demo-1/messages \
  -H 'Content-Type: application/json' \
  -d '{"prompt":"Summarize what we have discussed so far."}'
```

The agent, running on `claude-sonnet-4-6`, replied with a summary of both earlier turns: the three AI agent trends and the deeper look at context engineering. A session is the prompt history, tool calls and results that the SDK writes to disk, so keeping `/data` kept the conversation.